Nadia, a product manager, needs to show three possible layouts for a settings screen tomorrow. Her past mockups were slide drawings with invented buttons, and engineers complained that they looked nothing like the components the team actually ships.

Claude Design addresses both problems. It takes a written brief, sketch or reference screenshot to a working UI prototype without any code from her, and it can generate several variations quickly so that she can compare directions. The prototype can use her team's design system, so what she hands off matches what engineering will build.

When feedback arrives, Nadia never has to edit markup. She can iterate on layout, copy or interactions in three ways: on the canvas, with a comment, or by asking Claude for the change. Claude Design is available in any conversation with Claude and at claude.ai/design.